Whether an organization needs a new key depends on where it runs Claude. On Claude Platform on AWS or Claude Models on Google Cloud (Anthropic managed), it needs none, because turning on the Compliance API is the only setup step. Two other types do create a key once the API is on: a new Admin API key for a standalone Claude Console organization on the Claude API, and a Compliance Access Key, made in claude.ai, for a Claude Enterprise organization. For all four types, the work starts with Compliance API enablement.